A general counsel finds the bracketed labels after each citation in a contract review memo distracting. He asks whether they could be removed or merged into one general "please check" note.

The dpa-review skill in Anthropic's claude-for-legal privacy-legal plugin says no: "Never strip or collapse the tags." Each tag records where a citation came from. Citations retrieved by a tool keep their source tag, which is `[Westlaw]`, `[Commission / regulator site]` or the MCP tool name. Web-search citations remain `[web search — verify]`, and citations the user supplied remain `[user provided]`. Citations from model knowledge carry one of three tiers, `[settled]`, `[verify]` or `[verify-pinpoint]`, in place of a single blanket tag.

The skill's rationale is that tiering surfaces the real verification work, because "a reader who verifies everything verifies nothing."